A developer on a real-estate listing generator is connecting Claude API traces to her company's monitoring vendor. She has prepared an endpoint URL and headers, but once she picks the vendor in the Claude Console form, those boxes are absent and the form asks for an API key.

This is the intended behavior of the **Provider** field on an OpenTelemetry destination, the configuration that tells the Claude API where to deliver spans. **Provider** identifies the observability platform. When a listed platform is selected, the Console asks for that platform's own details, such as an API key, in place of three fields: **OTLP endpoint URL**, **Request headers** and **Traces endpoint URL**.

Since her vendor is listed, she supplies the details it requests. A team whose platform is missing from the list chooses **Custom** and configures those URL and header fields directly.